QA engineer Beatriz has Claude Code run browser tests with Playwright on a Mac, and her colleague does the same with the iOS Simulator. Inside the sandbox, both tools need to contact macOS system services, and neither person has listed any.

Tools that communicate over XPC need their services named in `sandbox.network.allowMachLookup`. This Claude Code setting, unset by default, is an array of additional XPC and Mach service names that the macOS sandbox may look up. Her colleague's entry looks like this:

```json
{
  "sandbox": {
    "network": {
      "allowMachLookup": ["com.apple.CoreSimulator.*"]
    }
  }
}
```

Beatriz lists the service names Playwright uses in the same way. Every listed service is a route out of the sandbox: sandboxed commands can reach it, and the sandbox doesn't confine what that service does for them.